**Q: If I ask @Claude to dig into an alert in our on-call channel, that doesn't come out of my own seat, correct?**

Correct. Work that Claude Tag (@Claude in your Slack channels) does in a channel bills to an organization usage balance, and that balance has a spend limit. It is not charged to the seat of the person who asked. An Owner of the Claude organization funds the usage balance and sets the spend limit. The On-Call Kit's TAG-SETUP.md notes one different case: a direct message with Claude runs on your own claude.ai seat with your limits, not on the channel's setup.